A custom connector gives a developer a way to test MCP elicitation in Claude. Elicitation is the Model Context Protocol feature, on specification version 2026-07-28, that lets a remote MCP server ask the person for input with a form or link during a tool call. The developer adds the server to Claude as a custom connector and watches a real call. Older versions of the Claude mobile apps don't always show a request, so the app should be updated before testing there.